No single maintainer in the Model Context Protocol (MCP) community owns UI, protocol tooling and test infrastructure together, and rebuilding the MCP inspector touches all three. Several maintainers therefore collaborate on it. Their output is a common code base meant to be reused as much as possible by the browser, command-line and terminal inspectors, known as Inspector Core, plus a comprehensive testing apparatus. This collaboration is the Inspector V2 Working Group.